The bash tool for Claude runs client-side, inside the developer's own environment, and applies to `/v1/messages` requests that include the `bash` tool. Its HIPAA status is eligible. Its zero data retention status is also eligible, with one caveat: restrictions apply to Covered Models. That caveat is attached to the zero data retention status, so it should be checked against the model an application uses.